# Credentials and session state in Claude Code under the HIPAA configuration

Claude Code starts other programs as it works on a developer's computer: shell commands, hooks, and MCP servers. When an organization has the HIPAA configuration applied, in either its unified form (an organization setting on Claude Enterprise plans) or the earlier form for local sessions, Claude Code changes the environment that those programs receive.

The credentials Claude Code uses to reach Anthropic are stripped out. `ANTHROPIC_API_KEY` and `ANTHROPIC_AUTH_TOKEN` are two examples. A shell command, hook, or MCP server that Claude Code launches doesn't find them in its environment. Developers usually meet this as an authentication failure: an MCP server or hook that reads `ANTHROPIC_API_KEY` stops authenticating.

The removal is limited to Anthropic credentials. Cloud provider credentials and GitHub credentials stay in place, so a command that pushes to GitHub or calls another service still works, and it does so with that developer's access. The organization's Business Associate Agreement (BAA) with Anthropic doesn't cover the data such a command sends there. The Implementation Guide for Anthropic's HIPAA-ready offering has the full list of Eligible Services.

A related behavior concerns how long the restrictions last. Claude Code holds its HIPAA status until the program restarts. A developer who belongs to two organizations and runs `/login` to switch to a different one will find that the restrictions remain. For example, a hook that stopped authenticating under the first organization's HIPAA configuration is still subject to the credential removal after `/login`, because switching organizations doesn't clear the status. It lasts until Claude Code is restarted.